**Expiration as a handler duty for the memory tool**

The Claude API's memory tool stores files under `/memories` that persist from one session to the next, in storage that the developer controls. Expiration is one of the safeguards left to the implementing application. On a periodic basis, the application should find the memory files that have gone a long time without being accessed and delete them. The criterion is how long ago a file was last accessed, and the cleanup runs in the developer's own infrastructure because the tool operates client-side.